**Q: I shipped an update to my Claude Code plugin with `defaultEnabled` set to `false`, but existing users still have it switched on. Bug?**

That's expected. `defaultEnabled` in `plugin.json` only decides whether the plugin starts enabled when the user has no setting for it in `enabledPlugins`. Once that user's `enabledPlugins` entry has been written, it survives plugin updates, so flipping the default in a later release leaves an existing user's setting alone.

```json
{
  "name": "deploy-tools",
  "defaultEnabled": false
}
```

If you omit the field, the default is `true`. Also check the plugin's marketplace entry: a `defaultEnabled` value there overrides the one in your manifest.